A bakery owner named Tom hesitates before connecting his email, payment and social tools to an AI assistant. He pictures waking up to find a supplier paid twice or a half-finished post on the shop's feed.

The Claude Small Business plugin, available on Pro, Max, Ultra, Team and Enterprise plans, keeps Tom as the approval step. Its skills, which are sets of instructions for specific tasks, only draft, propose and stage work. Nothing sends, posts or pays until he approves it.

If Tom types "Pay the bills. Can I cover everything due this week and still make payroll?", the `/pay-the-bills` skill codes the bills, checks that he has the cash and lines up the payment run for his OK. He reads what Claude has staged, and the payments go out only when he says so.